**Q: We have a large pile of Claude requests that nobody is waiting on in real time. Is there a cheaper route, and what can the `claude-api` skill teach about it and about caching?**

Batch processing on the Messages API fits that workload: it runs offline at 50 percent cost. The `claude-api` skill, an open-source Agent Skill bundled with Claude Code, includes guidance on it.

For prompt caching, the skill covers three topics. One is prefix-stability design, or how to keep the start of a prompt stable. Another is breakpoint placement. The third is an audit for silent invalidators. Adding or tuning batch or prompt caching code in a file activates the skill automatically.